Claude Code's redesigned projects were announced by Anthropic on September 17, 2026 as a beta feature. At that point the beta was available to select Pro and Max Claude Code users, and Anthropic said more users would be added over the following week. In one of these projects, the user describes the work to be done and Claude manages it from there.